On a university's enrollment site, a front-end engineer is wiring up a "Get help" button that lets an applicant share the page with a staff member. The backend team mentions two different tokens, and she is unsure which one her page should receive.

Her page runs on the applicant's side, so it needs the customer token. In Zoom Cobrowse this token carries `role_type=1`, and the customer browser SDK uses it to start or share the session. That description comes from the "Two Roles Pattern" guide in the Zoom plugin of Anthropic's knowledge-work-plugins repository.

The other token, with `role_type=2`, belongs to the agent. The guide keeps token generation on the server, so her button should get the customer token from the backend. The recommended endpoint is `POST /api/customer/start`, which creates the session, the customer token and the PIN.